`system` and `tools` must be the same for any two Claude models in a route where one model prefix-checks the other's `thinking` blocks. The prefix check is the preserved-thinking test on the Claude API that the conversation before a block has not changed, and a different prompt or tool list counts as a change. A model outside such a pair can keep its own `system` and `tools`, as long as they stay unchanged across that model's turns.